**Decision guide: does an Anthropic BAA cover this use of Claude Code?**

A Business Associate Agreement (BAA) is the agreement that a customer executes with Anthropic for healthcare compliance. Work through these questions in order.

**Has your organization executed a BAA with Anthropic?** Everything below depends on it. An executed BAA extends to Claude Code in two configurations, and which one you can use depends on what is available for your organization.

**Is Zero Data Retention (ZDR) enabled for the relevant organization?** Claude Code with ZDR enabled is one of the two configurations. Not every organization can get ZDR.

**Do you meet the HIPAA configuration instead?** All of these must be true:

- The session is local, in the Claude Code CLI or in the Code tab of Claude Desktop.
- The account is a Claude for Enterprise account.
- The organization has HIPAA enabled.
- The organization has applied the unified HIPAA configuration, or has the earlier configuration for Claude Code (local mode) and Cowork (local mode).

**Is the work in a cloud session or in Remote Control?** Coverage for these begins only once two things have happened: the unified HIPAA configuration is applied, and an Owner has the feature turned on. The earlier configuration does not meet that requirement.

**Is Claude Code running in the Claude mobile app, or routed through a third-party cloud provider or a gateway?** Under the HIPAA configuration, none of these is covered.

For any service not named here, check Anthropic's HIPAA Implementation Guide, which holds the full list of Eligible Services.